Removing a user from a Zoom account after a refresh token was issued for them can leave the token pointing at a user ID that no longer exists. That ID lives in the token's `uid` field, so the Zoom plugin's `oauth-errors.md` file advises checking that the `uid` is valid and was entered correctly. Zoom signals the nonexistent user ID with "The owner of the token does not exist.", which is OAuth error 4735.